"Practical Considerations" in the DPA checklist of Anthropic's compliance-check skill (legal plugin) lists five checks for a Data Processing Agreement. Its liability provisions should align with, or not conflict with, the main services agreement, and its term should align with that agreement. Processing locations should be specified and acceptable. Specific security standards or certifications, such as SOC 2 or ISO 27001, should be required, and insurance coverage for data processing activities should be adequate. If no locations are specified, data could be processed anywhere, so the standard position is to require their disclosure. The skill is not legal advice.